# Onboarding conversation: who controls what Claude can search?

A new engineer and a team lead discuss Claude's web search tool.

**Engineer:** Do I need to ask someone to switch web search on before I use it in the Messages API?

**Lead:** Only if an administrator has switched it off. It's enabled for the organization otherwise. The control sits in the Claude Console under Settings > Capabilities, at platform.claude.com/settings/capabilities, and an administrator can also restrict the searchable domains from there.

**Engineer:** How would I notice that it's disabled?

**Lead:** A Messages API request that includes the tool fails outright. You get a 400 `invalid_request_error` saying web search is not enabled.

**Engineer:** Is that how hitting my own search cap looks too?

**Lead:** No. `max_uses` caps searches per turn, and going over it with direct calls gives you a `web_search_tool_result` that is an error with the code `max_uses_exceeded`. If the searches came from code execution, the code execution run ends with an error.

**Engineer:** And if I want to filter domains for one feature only?

**Lead:** Put a list on the tool:

```json
{"type": "web_search_20250305", "name": "web_search", "allowed_domains": ["example.com", "trusteddomain.org"]}
```

`allowed_domains` includes results only from those domains, and `blocked_domains` keeps domains out. Use one, because a request with both gets a 400. Leave the scheme off each entry.

**Engineer:** My second project uses Claude Managed Agents. Where do those lists go?

**Lead:** On the `web_search` entry of the agent toolset. That entry also takes `user_location`, which localizes results to where the user is.